The decision tree in the API Selection Guide of the partner-built Zoom plugin's team-chat skill (anthropics/knowledge-work-plugins) chooses between Zoom's Team Chat API, which posts as a user, and its Chatbot API, which posts as a bot. It asks three questions in order. First, are rich interactive messages needed? A yes selects the Chatbot API. Second, if not, are webhooks needed for slash commands or button clicks? A yes again selects the Chatbot API. Third, if neither applies, should messages appear as the user? Yes leads to the Team Chat API, and no leads to the Chatbot API.